**When a Managed Agents session has too many open workflow runs**

A session in the beta Claude Managed Agents API has a limit on workflow runs (background work its agent starts) that are still open, meaning not yet ended. If the session is at that limit, a new run is not created. A client detects this by watching `workflow_run.error` events, the only events on which the matching type appears, and checking whether `error.type` is `max_workflow_runs_error`.